A developer at a recipe-delivery startup installed a self-hosted Claude Managed Agents server with the server Helm chart. Because it runs in a cluster, she assumed it could log in to HashiCorp Vault with its pod identity, and she put this line in the `secret_store` section, which tells the server where to keep vault credential secrets:

```yaml
  kubernetes: { role: cma-server }
```

The login doesn't work. The `kubernetes` method uses the server pod's service account token, and the server Helm chart gives the server's pods no such token. With the chart, the `approle` method is the one that fits.

The `kubernetes` method is only for a Kubernetes install of the team's own whose server pod has a service account token. If the startup moves to such an install, it binds the Vault Kubernetes role to the server's namespace and service account. The sandboxes' namespace, `cma`, is the wrong target for that binding.